**Magnific Agent before and after Claude: a comparison**

Magnific, an AI creative platform, measured its agent on multi-step creative tasks under its previous orchestration setup and again after switching to Claude. The figures below come from Magnific's own evaluations, as reported in Anthropic's case study, and cover the first round after the switch. The study doesn't tie them to a named Claude version.

| Measure | Previous setup | Claude-powered agent |
|---|---|---|
| Multi-step tasks completed fully end to end | 18% | 45% |
| Average share of steps completed | 77% | 91% |
| Tasks where the user got what they wanted | 68% | 82% |
| Blind human-evaluation score, out of 100 | 66.3 | 88.9 |

End-to-end completion grew 2.5x, and the blind score gained 22.6 points. Other creative agents on the market scored 76.7 in that first round. The latest round used a stricter panel, which still ranked the Claude-powered agent first, at 83.7 against 81.9 and 77.1.

**What the "before" column looked like in practice.** Francisco Castro, Magnific's VP of Engineering, said the earlier orchestration models handled single-step prompt rewriting well enough and had trouble with long, multi-step creative work. He listed three failures: losing track of the brief across turns, calling the wrong tool, and stopping before the job was done.

Paying customers bore the cost. With completion at 18%, studios spent time and credits and then chained the tools together manually. Magnific added hand-written guardrails and retries, which made each new piece of the agent more expensive without curing the problem. Until the gap closed, the company couldn't offer end-to-end agentic work to enterprise customers with confidence.